**Q: I have coffee with a longtime donor tomorrow and I'm new to the team. Can Claude pull up what we have on her from Raiser's Edge NXT?**

It can, through the Blackbaud connector, which gives Claude access to constituent profiles. A constituent profile is a detailed donor record covering contact information, affiliations, and giving history. Try a request like this one:

```
Show me the profile for Jane Smith, including her contact information and recent donations.
```

Meeting prep like yours is one of the main uses for this lookup. It also helps when you want to review a relationship or verify that contact details are right. Claude returns only records that your Blackbaud account is authorized to access.